**A new teammate's first Claude Console visit on Claude Platform on AWS**

A new teammate's Claude Console user on Claude Platform on AWS is provisioned just-in-time, at first sign-in. The teammate starts in the AWS Console, opens the Claude Platform on AWS page, chooses between **Admin** and **Developer**, and clicks **Sign in**. A JWT (JSON Web Token) issued by the AWS Console accompanies a redirect to `platform.claude.com`. Because access is federated through AWS IAM, the teammate must first assume an IAM role holding one permission: `aws-external-anthropic:AssumeConsole`.